**Watching an agent improve at a company briefing**

Someone who wants to see an agent get better one capability at a time can do so with a single agent, a single task and four runs. The task stays fixed as a company briefing, and only one switch changes from one run to the next. This exercise is the guided demo, found in the `01-guided-demo` folder of Anthropic's `anthropics/agent-sdk-workshop` repository, a workshop on the Agent SDK with Python code.